**What the Java SDK fills in from an input class**

*Code review question. A pull request defines a Claude tool as a Java `BetaRunnableTool` with only a small class and a lambda. I see no schema, no parsing and no strictness setting. Is something missing?*

Nothing is missing. With the tool runner in the Claude Java SDK (beta), the input class is the definition. From it the SDK generates the tool's JSON schema and the code path that parses Claude's arguments into an instance of the class. The SDK also marks every tool defined this way with `strict: true`, so these tools use strict tool use even though the author never wrote that setting. For the review, concentrate on the fields of the input class and on the lambda's logic.